**Is it true that I can keep VS Code's file explorer on the left and put Claude Code on the right side of the window?**

That's true, with two conditions. Claude Code 2.0.56 gave the VSCode extension support for VS Code's secondary sidebar, which lets Claude Code appear in the right sidebar while the file explorer remains on the left. You need VS Code 1.97 or later, and you have to set sidebar as the Preferred Location in the config.

Terminal users got something in 2.0.56 as well: a setting that enables or disables the terminal progress bar (OSC 9;4).